`journal-entry-prep` is a skill in the Finance & Accounting plugin of Anthropic's GitHub repository anthropics/knowledge-work-plugins. It helps prepare journal entries with proper debits, credits and supporting documentation for month-end close. Its description says to use it when booking accruals, prepaid amortization, fixed asset depreciation, payroll entries, revenue recognition or any manual journal entry. The front matter of `finance/skills/journal-entry-prep/SKILL.md` marks the skill as not user-invocable:

```yaml
---
name: journal-entry-prep
description: Prepare journal entries with proper debits, credits, and supporting documentation for month-end close. Use when booking accruals, prepaid amortization, fixed asset depreciation, payroll entries, revenue recognition, or any manual journal entry.
user-invocable: false
---
```